**Crunching the brewery's own numbers**

At a regional brewery, one developer maintains an AWS account where Claude analyzes batch yields and answers questions for the operations staff. Nobody outside the company touches it. During linking in Anthropic's Verification Portal, the developer is asked what the account is used for.

**Internal use** fits. It covers assistants, coding help, or data analysis for you or your team, on an AWS account or a Google Cloud project. The alternative, **Customer use**, is for a product or service that people outside your business use.

The choice has lasting effects: some access levels work only with **Internal use**, and you need Anthropic support to change the answer afterward. If the brewery later builds something for its distributors, that belongs in a different account, because internal use and customer use are kept in separate accounts.